Printing the successful replies from a finished Message Batch, a group of Messages API requests processed by the Claude API as a batch, takes an async loop and one guard. The Anthropic TypeScript SDK delivers the entries by async iteration, so the loop is written as `for await`. Before touching the message, the code confirms that the entry's result type is `"succeeded"`. This runs after the batch reaches a `processing_status` of `'ended'`, on the value from `client.messages.batches.results()`.

```typescript
for await (const entry of await client.messages.batches.results(batch.id)) {
  if (entry.result.type === "succeeded") {
    console.log(entry.result.message.content);
  }
}
```